**Gathering retrieved descriptions into one list for Claude**

Claude answers from product description text, so the text found by several separate keyword searches has to be gathered in one place first. The Claude Cookbook tutorial on retrieval-augmented generation using Pinecone (Python, February 18, 2024, claude-2.1) starts an empty list before the keyword loop and adds to it after each query. The text comes from the `description` field of each match's `metadata`, reached by iterating over `search_results.matches`.

```python
results_list = []
for keyword in keywords_list:
    query_embed = vo.embed([keyword], model="voyage-2", input_type="query")
    search_results = index.query(vector=query_embed.embeddings, top_k=3, include_metadata=True)
    for search_result in search_results.matches:
        results_list.append(search_result["metadata"]["description"])
print(len(results_list))
```